Complaints are reaching an on-call engineer at a document storage company: some people say the company's Claude integration fails now and then, and others say it is slow. The integration has several tools, and he does not know which one is at fault.

His company's connector is published in Claude's directory, so the connector observability dashboard applies. Anthropic made it available in public beta on June 8, 2026, and one of its purposes is to help connector owners diagnose errors and latency. It shows health score, error rates and latency at a glance. It also gives per-tool error breakdowns, which pinpoint what is failing. He can start with the health score, error rates and latency for the overall picture, then use the per-tool breakdown to find the tool producing errors. The dashboard is in Claude under Directory in Organization settings.